Keel's Claude marketplace listing makes a two-part statement about where a user's work is kept: "Everything you create stays in your Keel workspace. Nothing is public unless you share it." Keel is a plugin for building and backtesting strategies for Hyperliquid crypto perpetual futures in Claude. The listing names sharing a result by link as one of the things a user can choose to do.